An administrator who wants to check one OpenTelemetry export target in a Claude API organization may need its settings, its present state, or the outcome of the latest deliveries to it. All three come back from one read request. The request is a GET to `/v1/organizations/telemetry_destinations/{destination_id}`, the beta organization endpoint called Retrieve a Telemetry Destination, where the target is known as a telemetry destination.